**Recognizing a GitHub repository resource in JSON**

A JSON body containing the line below describes a GitHub repository resource of a Managed Agents session:

```json
"type": "github_repository"
```

Next to `type`, the sample body carries an identifier in `id`, two timestamps in `created_at` and `updated_at`, a path in `mount_path`, the repository address in `url` and a nested `checkout` object. This is the sample that the Claude API gives for a 200 status from its beta Get Session Resource endpoint.